Log messages are handled at the session level and progress updates at the level of a single tool call in a Python SDK client for the Model Context Protocol (MCP). This split gives the client flexibility to treat each type of notification appropriately. The handler for logs is therefore supplied at session creation, as `ClientSession(read, write, logging_callback=logging_callback)`. The handler for progress is supplied with the call it tracks, as `session.call_tool(..., progress_callback=print_progress_callback)`.